Onboarding doesn't finish a platform's work for an Enterprise Frontier Safeguards (EFS) customer. Approval can be withdrawn by Anthropic, which may then refuse the customer's requests in an EFS-enabled workspace. Waiting for those refusals is slower than checking regularly, and relying only on status change events leaves some changes unseen. The platform therefore retrieves each customer's user profile on a schedule and reads the field `programs.efs`, named `Programs.Efs` in C# and Go.